**Questions developers ask before sending PDFs to Claude**

*Do I have to pick a particular Claude model to read PDFs?*
No. PDF support, which lets Claude work with the text, pictures, charts and tables in a PDF, comes with every Claude model.

*Is there a setting to enable?*
There is nothing to switch on. The feature is always on in the Messages API, and it is always on in Managed Agents as well.

*Which platforms offer it through both APIs with no limit on the source type?*
Three of them do: the Claude API, Claude Platform on AWS and Claude Models on Google Cloud (Anthropic managed). On each one, all models handle PDFs through the Messages API and through Managed Agents.

*My team runs on Amazon Bedrock. What changes?*
The coverage is equally wide, with all models and both the Messages API and Managed Agents, but the PDF must arrive as a base64 source. That means the file is encoded and placed in the request itself. A reference to an uploaded file by `file_id` is not a base64 source.

*Can PDF requests run under zero data retention?*
PDF support is eligible for zero data retention, and the endpoint where that eligibility applies is `/v1/messages`. One exception matters: restrictions apply to the models that Anthropic classes as Covered Models.

*What if I have a large number of PDFs rather than one?*
Use the Message Batches API. It is meant for high-volume work, and one call to it can carry many PDF requests.